A database administrator is about to hand a large, aging database to an automated migration service and wants to know the order of operations before she agrees.

In database modernization, Caylent Accelerate, the Claude-based delivery system from the cloud consultancy Caylent, follows a set sequence. Before any translation begins, the pipeline parses the full inventory, classifies every object by complexity and retires dead code. Claude then translates the active objects into the target dialect, the database language of the destination platform, and tests them.

Next comes a check: the guardrail agent validates each translation before it commits. Finally, a summary agent turns the results into a business-ready assessment with time and cost projections. Caylent's engineers validate edge cases and the final output. The order had a large effect at the software company Arborgold, where 1,850 of 2,500 procedures proved to be dead code.